**Releasing the agent's postponed turn**

Raising or removing the budget is what lets an agent in Claude Managed Agents (beta) respond to a dynamic workflow run that ended while the session was paused for having reached it. Waiting longer changes nothing: `workflow_run.status_ended` may already be in the event history, yet the agent takes no turn on that run's ending notice until the client acts. The condition to check for is a session paused at its budget, reported through the `budget_reached` stop reason.